A backend engineer keeps seeing his company's assistant cut off halfway through a task, returning partial answers. He suspects the cap he set on actions per run, not the model.

Dust, an AI agent platform, ran into the same ceiling. Earlier models produced truncated or unreliable results past a handful of tool calls, the actions an agent takes in other systems. Once Claude could chain many steps accurately, Dust's limits became the constraint. "Our existing defaults, three tools per run with a maximum of eight, were too restrictive," said CTO Stanislas Polu. "The model would hit the tool limit and produce truncated results." Dust redesigned its execution loop to support up to 24 tool calls per run. Anthropic's case study reports this without naming the Claude versions involved.